Developers who want the Claude API to summarize old turns of a long conversation automatically should check their model first. In the Opus family the cutoff is version 4.6, and the Sonnet family has the same cutoff: 4.6 or any later release. For Fable and Mythos, versions 5, 5.1 and 5.2 qualify. Those are the models that support the beta feature named compaction.